**What the skill scanning limits leave out (Claude Desktop on 3P)**

The size and file type limits of skill scanning, the check for malicious skills and plugins in Claude Desktop on third-party (3P), don't apply to files that a scan skips. PNG images, JPEG images, and PDFs are examples of skipped files. When a skill or plugin does break a limit, the app refuses it and tells the user why. No scan record is sent for that refusal, so the organization's OpenTelemetry collector, which receives scan records, gets none.